**Q: Mid-rollback of self-hosted Claude Managed Agents on Kubernetes, the migration log lists the version I'm leaving. How do I know I'm reading the correct log?**

Look at the number after `binary:`. The correct log has the old release's number there, so if it shows the new release's, rerun the command (`$server` holds your server Deployment's name):

```bash
kubectl -n cma-server logs job/$server-migrate
```

Timing matters: read it while Helm is waiting in your second terminal, since the log of a failed migration disappears. If you miss it, deploy the server chart again from the old archive's top directory:

```bash
helm upgrade cma-server kubernetes/server/chart --namespace cma-server -f cma-server-values.yaml --wait
```